**Joining and leaving a group**

Moving a Claude Enterprise responder into a group and out again takes the same two identifiers both times: the group's ID and the member's ID. Leaving happens through `DELETE /v1/organizations/rbac_groups/{rbac_group_id}/members/{user_id}`, which has both in its path. Joining returns an object with fields of those two names. In Python, the group ID comes first without a keyword, and the SDK method is the beta `rbac_groups.members.add`:

```python
client = anthropic.Anthropic()

membership = client.beta.organization.rbac_groups.members.add(
    "rbac_group_01UvWxYzAbCdEfGhIjKlMn",
    user_id="user_01AbCdEfGh",
)

print(membership.rbac_group_id, membership.user_id)
```